**I'm writing a downloader for North Carolina, Indiana and Missouri Medicaid documents. What formats should I expect?**

Expect PDFs from the first two and mostly Word files from the third, going by the state Medicaid policy checklist in the fraud-detection skill of Anthropic's anthropics/healthcare repository. North Carolina publishes about 150 numbered Clinical Coverage Policies as direct `/download` PDFs. Indiana publishes about 60 IHCP Provider Reference Modules as per-topic PDFs at `/files/modules/<slug>.pdf`. Missouri's MO HealthNet has about 40 program manuals, reached through `/media/pdf/<slug>` wrappers that lead to dated DOCX files in most cases and to PDFs in the rest. The checklist records that curl can fetch documents from all three states without a login.